If Canva keeps rate-limiting a campaign partway through, the business owner decides what happens next. The choices are to drop to 1 candidate per remaining row, to pause and come back in 60 minutes when quota refills, or to work with the designs already made and go on to captions. The prompt is triggered by any `quota_exceeded` or daily-cap error, or by the session's second `RATE_LIMIT_EXCEEDED`, and generation halts at once without another attempt. This stop rule is written into canva-creator, a skill in Anthropic's small-business plugin.